Someone who wants to start agents that look for candidates, or to check candidate and usage insights, while working in Claude can turn to a plugin built around those tasks. That plugin is Juicebox, found among the Claude marketplace listings on claude.com at claude.com/marketplace/plugins/juicebox. The insights it surfaces come from Juicebox, and the agents it launches are sourcing agents.